Did the earlier fix hold? To answer that, prior nonconformance reports and CAPAs (corrective and preventive actions) are searched in the Microsoft 365 quality document library while the new report is being written. A second action is conditional: if locating the suspect parts shows some of them at a customer, an escape notification is drafted automatically against its contractual clock. Both instructions to Claude are part of `ncr-writeup`, a skill in Anthropic's Claude for Manufacturing plugin.